Three effects on Claude Fable 5.2's prose showed up when Anthropic tested one system prompt addition. Final reports from agentic tasks were less dense, those reports used fewer semicolons, and sentences on workflow automation tasks got shorter. The addition was the "Communicating clearly" block, which tells the model to write for an intelligent reader who lacks context. As for the model's writing in general, early testers ranked it above Claude Fable 5.1's and found it similar in clarity to Claude Opus 5.5's.